**Why a site can open up after updating to Claude Desktop 20.12914.0**

A site that Claude couldn't open in the built-in browser can become reachable once Claude Desktop on third-party (3P) updates to 20.12914.0 or later. This affects organizations that use the `block` site policy together with a host list in `allowedEgressHosts`. Older versions opened a site only if both the egress list and the allowed-domains list contained it. Newer versions no longer need the egress entry.

To keep such a site closed, edit the configuration ahead of the update: either add the site to `builtinBrowserBlockedDomains`, or delete it from `builtinBrowserAllowedDomains`.